**Q: Is there a "stream" permission I'm missing? I want a small terminal tool to tail live output from Claude Managed Agents sessions on Claude Platform on AWS.**

No dedicated streaming action is involved. The AWS IAM action `GetSession` authorizes both live routes:

```text
GET /v1/sessions/{id}/events/stream          (whole session)
GET /v1/sessions/{id}/threads/{id}/stream    (one thread)
```

The same grant opens the ordinary, non-streaming reads as well: `GET /v1/sessions/{id}/events`, the session's `/resources` and `/resources/{id}`, its `/threads` and `/threads/{id}`, and `/threads/{id}/events`. Since one action covers all of them, giving your tool the ability to tail a session also lets it read that session's events, resources and threads.